An engineer at a car dealership network builds a report on newly trusted devices. His key covers one dealership's organization, and the report shows sign-ins and sign-outs but no device enrollments.

Device events such as `trusted_device_enrolled` are account-level activities in the Compliance API Activity Feed, meaning they belong to a member's account and have a `null` `organization_id`. The feed returns them only to a key for the parent organization. A key for a single linked organization receives copies of sign-ins and sign-outs in their place, which explains what he sees.

He should run the report against `GET /v1/compliance/activities` with a parent organization key that has the `read:compliance_activities` scope. Members appear when their email domain is verified. An organization with no parent organization does not receive these activities at all.